A tagged ID of the form `spl_...` uniquely identifies an Anthropic spend limit, and two RFC 3339 datetimes record when that limit was created and when it was last modified. The Anthropic Terraform provider exposes all three on its `anthropic_beta_spend_limit` resource as read-only values: the identifier as `id`, the creation time as `created_at`, and the last modification time as `updated_at`.